**Q: I want to add a review rule for the Java SDK repo. What's REVIEW.md, and can I just edit it anywhere?**

REVIEW.md in the anthropics/anthropic-sdk-java repository, home of the Anthropic SDK for Java, holds code review instructions. It lists what a reviewer should report as Important, on top of functional bugs, and what a reviewer should not report. You can't edit it just anywhere, because a generator writes most of the file. Rules for reviewing the repository's hand-written code go under the heading "This repository's own rules". In the file's words, "a change anywhere else in the file belongs in the generator." A rule about the Java repository's own hand-written code therefore goes under that heading, which has its own lists of things to report and things not to report.